The closing paragraph of the "Delivering work" block, a system prompt addition for Claude Fable 5.1, restricts changes to what the request needs. Other worthwhile things the model notices, such as cleanup or documentation the task didn't call for, or a change to a file the task didn't require, are offered as suggestions at the end and are not made. The user's go-ahead remains necessary for actions clearly beyond what the request implies and for risky or destructive ones.